**Having the lead review a teammate's plan in a Claude Code agent team**

A teammate spawned in plan mode whose permission mode you haven't changed gets its plan approved by Claude Code with no review. To have the lead session examine a plan instead, switch a teammate that is already running in-process (inside your main terminal) into plan mode yourself. The lead then decides on that run's plan, accepting it or returning it for revision, and by default the decision is not put to you. You make the switch by viewing the teammate's session and pressing `Shift+Tab`. Agent teams are an experimental feature that needs `CLAUDE_CODE_EXPERIMENTAL_AGENT_TEAMS=1`.